A deny-by-default policy, applied down to the level of the individual tool, is one of the controls that Palo Alto Networks describes for Claude's requests to MCP servers and databases. The company's listing adds that each request carries two identities, the signed-in user and the agent, and that each one gets a record in the audit log. These controls belong to the plugin named Idira Secure AI Agents.